**Letting members run Claude Science code directly on their computers**

Running code directly on a member's Mac, Windows PC, or Linux computer offers less protection for files, and it isn't offered to certain organizations, HIPAA organizations included. Where it is available on a Team or Enterprise plan, turning on **Remote Control** and **Members' computers** for Claude Science isn't the whole job. The Owner must also check **Organization settings > Claude Code** and leave **Desktop** switched on there.